"Building with the Claude API" is a Claude Academy course in the "Build with the API" group. It has 67 lessons and 8 quizzes, takes 9 hr, and offers a completion badge. Among the courses in the catalog that list a duration, none runs longer than this one.